Every morning, a developer at a wholesale plant nursery pastes greenhouse sensor readings into prompts by hand. The readings come from an MCP server in the nursery's Kubernetes cluster, and the Anthropic Helm chart for MCP tunnels on Claude Platform is already installed there.

What remains is to attach that upstream MCP server, meaning the server behind the tunnel, to a Managed Agent or to the Messages API. Either one can use it. The developer supplies this address in a Managed Agent session or a Messages API request:

```
https://<route>.<your-tunnel-domain>/<path>
```

Here `<route>` is a key from the chart's `gateway.config.routes`, and `<path>` is whatever path the MCP server serves at. Making a request with this address also verifies the deployment end to end from Anthropic's side.

MCP tunnels on Claude Platform are in research preview, and access must be requested at https://claude.com/form/mcp-tunnels.